Detecting failed tools turn by turn in Ruby starts with making sure the newest history entry really contains tool results: its `[:role]` must be `:user` and its `[:content]` an Array. Only then is each block checked with `block[:type] == :tool_result && block[:is_error]`. Two exits bound the loop, a missing message and a stop reason other than `:tool_use`. The driver is `runner.next_message` on the Claude API's beta tool runner, created by `client.beta.messages.tool_runner`.

```ruby
loop do
  message = runner.next_message
  break unless message

  last = runner.params[:messages].last
  if last && last[:role] == :user && last[:content].is_a?(Array)
    last[:content].each do |block|
      if block[:type] == :tool_result && block[:is_error]
        puts "Tool error: #{block[:content]}"
      end
    end
  end

  puts message.content
  break if message.stop_reason != :tool_use
end
```